Before Claude can use a developer's tool, that tool needs a schema and a description that is written well enough to be effective. The developer may also want a say over when Claude calls it. On Claude Platform, schemas, descriptions and control over the timing of calls all fall under one topic, named defining tools. It is distinct from handling tool calls, which covers parsing `tool_use` blocks and formatting `tool_result` responses.